**Code review: a Claude Code marketplace allowlist with wildcards**

The goal of this change to `managed-settings.json` is to let Claude Code users add plugin marketplaces from the `acme-corp` GitHub organization. It edits `strictKnownMarketplaces`, the managed allowlist of marketplace sources.

```json
{
  "strictKnownMarketplaces": [
    { "source": "github", "repo": "acme-corp/tools-*" },
    { "source": "github", "repo": "*/plugins" }
  ]
}
```

**Blocking: neither entry matches anything.** Claude Code accepts a wildcard only when it replaces the whole repository name. A partial name like `acme-corp/tools-*`, a wildcard owner like `*/plugins` and a bare `*` are all ignored as invalid. The valid form, called an owner wildcard, needs Claude Code v2.1.223 or later:

```json
{
  "strictKnownMarketplaces": [
    { "source": "github", "repo": "acme-corp/*" }
  ]
}
```

**Check: do any teams pin a `ref`?** The `ref` field names a branch, tag or commit SHA. In the allowlist, an owner wildcard treats `ref` the way exact entries do. The corrected entry has no `ref`, so it admits only sources that specify none. An entry that carries a `ref` admits only sources with that exact ref.

**No change needed for `path`.** The `path` field locates the marketplace file in the repository, and here the wildcard is looser than an exact entry. Without `path`, the entry accepts any path inside the repository. Adding `path` would require that exact value.

**Note for the blocklist.** The same wildcard in `blockedMarketplaces` reads omitted fields broadly. Leaving out `ref` blocks all refs of the matched repositories, and leaving out `path` blocks all of their paths.